**Review exercise: the Docker Compose backup load**

Study this command from a self-hosted Claude Managed Agents restore, run in the old release's Compose directory, then answer the questions.

```bash
docker compose exec -T postgres sh -c 'psql -U "$POSTGRES_USER" -d postgres \
    -c "DROP DATABASE IF EXISTS ${POSTGRES_DB}_restored" -c "CREATE DATABASE ${POSTGRES_DB}_restored"' \
  && age -d -i cma-backup.agekey cma_server-<old-version>.dump.age \
  | docker compose exec -T postgres sh -c 'pg_restore -U "$POSTGRES_USER" -d "${POSTGRES_DB}_restored" --no-owner --exit-on-error'
```

**1. Which parts do you edit?**
Only the two file names. Replace `cma-backup.agekey` with the path to the backup key and `cma_server-<old-version>.dump.age` with the path to the backup. The `postgres` container supplies `$POSTGRES_USER` and `$POSTGRES_DB`, so those stay as written.

**2. What version of `age` is required?**
Version 1.4.0 or later of this encryption tool.

**3. The stack has a custom project name and extra Compose files. What must the terminal already hold?**
It needs `COMPOSE_PROJECT_NAME` exported with that name, and `COMPOSE_FILE` listing all the files, counting `docker-compose.yml` and any `docker-compose.override.yml`. One valid form is `export COMPOSE_FILE=docker-compose.yml:docker-compose.egress.yml`.

**4. The output shows `DROP DATABASE`, `CREATE DATABASE`, and then an error. Did it work?**
No. Success means those two lines with no error following. Correct the cause and run the identical command again.

**5. The load succeeded, but the rollback is called off. Is it too late?**
Not if the restored and current databases have yet to be swapped. Run `docker compose down` in the old Compose directory, followed by `docker compose up --build -d` in the new one.